**Q: In models from Anthropic's dcf-model skill, blue text means a typed-in input and green means it's pulled from another tab, yes?**

That's correct. The dcf-model skill in Anthropic's financial-services GitHub repository uses three font colors in the discounted cash flow (DCF) models that it builds in Excel: blue for inputs, black for formulas, and green for links between sheets. The workbook has two sheets, DCF and WACC (weighted average cost of capital), so a green figure on one is linked from the other. The convention is checked before delivery: it appears in the skill's mandatory structure verification and again among the required items of its final output checklist.